**Forward to the toolset or back to an earlier computer use version**

Once the Claude API has refused a computer use tool version for a given model, the request can move in either of two directions. One is an earlier tool version, which is an option only if one is listed for that model on that platform. The other applies to models that support the computer use toolset: replace `computer_20251124` or `computer_20250124` with `computer_toolset_20260801`, then complete the remaining migration changes beyond the type name.